A loyalty-points service needs a tricky balance update, and its developer wants several independent reviews plus tests without losing a single owner for the design. The engineering-team pattern in Claude Managed Agents (beta) fits: a lead agent coordinates specialists that each run in a separate thread of one session. The lead, on `claude-opus-5-6`, writes the change itself. In parallel it then sends the changed paths and invariants to three Concurrency reviewer threads, all spawned from one rostered agent, and gives a Test writer the module path and test command. When reports return, the lead merges and de-duplicates the findings and checks each against the code before acting on it. It makes the fixes and has the Test writer re-run. Design decisions and the final summary stay with the lead. Write this sequence into the lead's `system` prompt when creating it with `client.beta.agents.create` in Python.